**Managing context on Opus 4.6 with no SDK setup**

A developer running a long agentic task on Opus 4.6 can have context managed automatically and skip SDK-level configuration altogether. There is no need to set up `compaction_control`, the Anthropic Python SDK parameter that compresses history after a token threshold is passed. The recommended option for this model, according to the Claude Cookbook's compaction recipe published November 24, 2025, is server-side compaction. Older models, and setups that hand summarization to a cheaper model, are the cases where the SDK parameter is still useful.